Before shipping a feature that lets cut-off lesson plans continue, the two founders of a language-school app update their internal list of dependencies. One column records each dependency's release stage and the terms it comes under, and the row for the new Claude capability is blank.

The capability is Resumable Messages, which lets a request pause and be resumed, with or without streaming. Its stage is beta, and its beta header is `resumption-2026-10-08`.

As a beta feature, it is provided under the customer's agreement with Anthropic, such as the Commercial Terms of Service (https://www.anthropic.com/legal/commercial-terms), and under the Beta Services section of the Service Specific Terms (https://www.anthropic.com/legal/service-specific-terms). The founders enter "beta" in the row, name the agreement they hold with Anthropic, and link the Beta Services section beside it.